An independent consultant owes follow-up messages to three prospects she met last week. Some she wants to look over as drafts, and one is ready to go out. Since her client records are in Day AI, a CRM built from emails, chats and meetings, she asks whether its Connector for Claude handles messaging as well as records.

It includes three tools in that area. The Day AI listing in the Claude marketplace names `create_email_draft`, `send_email` and `send_notification`. Drafting and sending appear as two separate tools, which matches her split between messages to review and a message to send. `send_notification` is listed apart from the two email tools. These sit beside the Connector's tools for reading and updating CRM data, so messaging and customer records come through the same connection.